Asked about the weather in two cities, an assistant built on the Claude API has two lookups to make, and its developer may or may not want those tool calls made in parallel. Claude Platform leaves the choice open, since parallel tool calls can be enabled and can be disabled. The feature area that covers turning them on, formatting them and turning them off is parallel tool use.